Overnight, a bookstore chain generates shelf-card blurbs for new arrivals, and nobody sees them until morning. When a reply came back incomplete, the old handler stitched it together: it resent the fragment as the last assistant message so that Claude would finish it. After the move to Claude Sonnet 5.6, that recovery path itself fails, since Claude 4.6 and later models and Claude Mythos Preview return a 400 error for a prefilled last assistant turn.

Where a continuation is part of error handling or incomplete-response handling, the suggested replacement on the Claude API is to retry the request. The condition is that retrying carries no UX penalty, which holds here because no one is waiting. If a retry would hurt the user experience, the alternative is a user message that quotes the interrupted ending and asks Claude to continue.